**How to run a review with `/code-review` and read the result**

These steps apply to the code-review skill in the Engineering plugin from Anthropic's repository anthropics/knowledge-work-plugins.

1. Install the plugin.

```bash
claude plugin marketplace add anthropics/knowledge-work-plugins
claude plugin install engineering@knowledge-work-plugins
```

2. Invoke the skill with the change you want examined. Its argument hint is `<PR URL, diff, or file path>`, where PR means pull request.

```
/code-review <PR URL or file path>
```

If you give no specific file or URL, the skill instructs Claude to ask what to review.

3. Follow the skill's three tips. Provide context, since remarks like "This is a hot path" or "This handles PII" help focus the review. State your concerns, because "Focus on security" narrows it. Include your tests, so that their coverage and quality are checked too. Test coverage is one of the skill's maintainability items, next to naming clarity, single responsibility, duplication and documentation for non-obvious logic.

4. Read the markdown report, which is headed "Code Review: [PR title or file]". It opens with a Summary of 1-2 sentences on the changes and their overall quality. Critical Issues follows as a table giving file, line, issue and severity, and Suggestions is a second table giving file, line, suggestion and category. What Looks Good holds positive observations.

5. Check the last section, Verdict. It states one of three outcomes: Approve, Request Changes or Needs Discussion.